Result caching in the Claude API's web fetch tool improves performance and cuts redundant requests, at the cost that returned content might not be the latest version at the URL. The behavior is managed automatically and may change over time. Setting `"use_cache": false` fetches fresh content but increases latency. It requires `web_fetch_20260309` or later, so Microsoft Foundry deployments hosted on Azure, which support only `web_fetch_20250910`, lack it.

```json
{ "type": "web_fetch_20260309", "name": "web_fetch", "use_cache": false }
```